# Migration note: prompt caching when a support bot moves from Claude Haiku 4.5 to Claude Haiku 5.5

Two prompt caching behaviors differ between these models. Prompt caching lets the Claude API resume from a stored prefix of a request, and each model sets a shortest prompt that it will cache.

**Minimum length.** Claude Haiku 4.5 caches nothing under 4,096 tokens, while Claude Haiku 5.5 needs 512. A 1,200-token prompt that was too short before the move qualifies after it. The thresholds for other targets are:

- **512 tokens:** Claude Fable 5.2, 5.1 and 5; Claude Mythos 5.2, 5.1 and 5; Claude Opus 5.6, 5.5 and 5; Claude Sonnet 5.6 and 5.5; Claude Haiku 5.5.
- **1,024 tokens:** Claude Opus 4.8, Claude Sonnet 5, Claude Sonnet 4.6, and Claude Opus 4.1 (retired on Anthropic-operated platforms).
- **2,048 tokens:** Claude Mythos Preview and Claude Opus 4.7.
- **4,096 tokens:** Claude Opus 4.6, Claude Haiku 4.5, and Claude Opus 4.5 (deprecated on Anthropic-operated platforms).

These figures hold wherever the model is offered on the Claude API, Claude Platform on AWS, Claude Models on Google Cloud (Google managed) and Claude in Microsoft Foundry. Amazon Bedrock (`bedrock-mantle`) is run by AWS, so its minimums come from the Bedrock prompt caching documentation.

A heavily reused prompt that still lands just under the new threshold is worth lengthening, since cache reads cost far less than uncached input.

**Thinking history.** When a request with thinking receives a non-tool result, Claude Haiku 5.5 preserves earlier thinking blocks by default and the messages cache stays valid. Claude Opus 4.5 and later Opus models, Claude Sonnet 4.6 and later Sonnet models, and all Claude Fable and Claude Mythos models do the same. Claude Haiku 4.5 falls among the other models, which strip previously cached thinking blocks and remove the messages after them from the cache.